**Activity Feed and transparency log compared**

Access Transparency events (`anthropic_access` and `cmek_preserve`) reach eligible customers in two places in the Compliance API. The Activity Feed serves the events, and the transparency log, in beta, commits to them in a signed append-only structure. The two share credentials but differ in order of writing and in lifespan.

| | Activity Feed | Transparency log |
| --- | --- | --- |
| Credential | Compliance Access Key with `read:compliance_activities` | The same key and scope |
| Arrival | Within 2 business days of the access | Once the event is eligible to be served, before the feed serves it |
| Lifespan | 6 years | No expiry |

**Credentials.** Granting feed access grants log access. The log has no permission of its own, so a key that reads an organization's feed, at the organization or the parent level, also reads every entry, along with the event fields inside entry bundles.

**Ordering.** An event is written to the log first and served on the feed second. A reconciliation script may therefore find, for a short time, a log entry with no matching feed event, and it should not flag this as a discrepancy. The log is no shortcut to early information, though: an event that is not yet eligible to be served is not in it.

**Lifespan.** Feed activities follow the feed's retention period. Log entries stay: Anthropic does not delete them, and the read-only endpoints give customers no means of deleting or editing one. The log remains after an organization stops using Access Transparency and after the organization itself is deleted, because a log that dropped entries would be making the very change it is meant to detect. As a result, an event's leaf fields, the ones serialized into the log, are kept in entry bundles for as long as the log is.